Activity summaries in the Claude Enterprise Analytics API give organization-level numbers for a Claude Enterprise organization: daily, weekly, and monthly active users, seat counts, and pending invites. The same API also provides project, skill, and connector usage, which are adoption breakdowns for classic projects, the new projects experience, skills, and connectors.